Too brief, too wordy, or focused on the wrong details: any of these can make an agent's interim messages a bad match for a product. An explicit description in the prompt of what the messages should look like, backed by examples of good ones, is the way to correct them. This is how to recalibrate the user-facing progress updates that Claude Opus 4.8 writes during long agentic traces, whether the trouble is their length or their contents.